**A spreadsheet of membership events without any code**

Keisha, an Owner for a university department's Claude Desktop deployment, is tidying up after the semester. She wants a list of invitations, role changes, and group changes that she can sort in a spreadsheet. A colleague tells her she'll need an API key and a script.

She needs neither. A member with the Owner or Primary Owner role can export the organization's audit logs from the Enterprise Admin Console as a zipped CSV file of events such as invitations, role changes, and group changes. The **Compliance API** switch can stay off, and no API key is required.

The export starts from **Export logs** under **Compliance** at **Organization settings > Desktop 3P > Telemetry & updates**. It covers dates within the past 180 days and leaves out some changes, such as new API keys and saves of the Claude Desktop configuration and permission policies.